# Decision guide: does this Managed Agents session need a budget?

A budget in Claude Managed Agents (beta) is a spending cap on one session. The question has a deadline: it must be answered before the session is created, because a session that begins without a budget cannot be given one later.

**If the session needs no cap,** the parameters in the Anthropic Rust SDK name an existing agent and environment, and `.budget(...)` is omitted. Choose this path only if you accept that the session will stay uncapped.

**If the session needs a cap,** three pieces fit together:

1. A `BetaMonetaryAmount` holds the figure as a string of cents plus a currency such as `BetaCurrency::Usd`. A $60 limit is `"6000"`.
2. `BetaManagedAgentsBudget::limit(cap)` wraps that amount in a budget value.
3. The `.budget(...)` method of `SessionCreateParams` receives the wrapped value.

```rust
let cap = BetaMonetaryAmount::builder().amount("6000").currency(BetaCurrency::Usd).build();
let params = SessionCreateParams::builder()
    .agent(&agent_id)
    .environment_id(&environment_id)
    .build()
    .budget(BetaManagedAgentsBudget::limit(cap));
let session = client.beta().sessions().create(params).await?;
```

Placement in the chain follows a fixed pattern. The builder opens, the agent and environment IDs are set, `.build()` is called, and only then do the extra settings appear. `.budget(...)` is one of those later settings, and `.async_tools(...)` is chained at the same stage when the session uses async tools.

**If you are unsure,** remember which choice is final. Leaving the budget out at creation removes the option of capping that session, so any limit you might want has to be in `params` when `create` runs.